# Troubleshooting: an MCP client does not display a server's icon

**Applies to:** Model Context Protocol (MCP) specification 2026-07-28. A server lists an image in the `icons` property of a tool, prompt, resource or implementation, and a client that renders icons shows nothing. Security and format rules for icons explain the likely causes.

**The `src` uses plain HTTP.** The required `src` field may describe an HTTP/HTTPS URL or a base64 data URI, yet consumers must confirm that it is HTTPS or `data:`. Serve the image over HTTPS or embed it as a data URI.

**The scheme is unsafe.** URIs starting with `file:`, `ftp:`, `ws:` or `javascript:`, and local app URI schemes, MUST be rejected by clients.

**The URL redirects.** Clients disallow redirects that switch scheme or move to a host on another origin. Point `src` at the final location.

**The image lives on another origin.** Consumers verify that an icon URI comes from the same origin as the server, to limit the data and tracking information exposed to third parties. Host the file on the server's origin.

**The image needs a login.** Icon requests carry no cookies, `Authorization` headers or client credentials, so a protected URL will not load.

**The declared type does not match the file.** MIME type information is advisory. Before rendering, the client validates the type and the contents, detects the real type from magic bytes (the signature bytes that identify a file format), and rejects a mismatch or an unknown type. It also keeps a strict allowlist of image types.

**The format is not guaranteed.** Icon-rendering clients MUST support `image/png`, `image/jpeg` and `image/jpg`, while `image/svg+xml` (which needs security precautions) and `image/webp` are recommended at SHOULD level. Adding a PNG version covers clients without them.